**Who decided this value? Tracing a grant's fields**

When a field in a decoded Claude Managed Agents JWT looks wrong, it helps to know who set it. If it's the audience, `aud`, look at your own authorization server's metadata. If it's `scope`, `aud_tenant` or `nickname`, the customer running the agents chose it. The remaining ten documented claims come from Anthropic: `platform`, `agent_id`, `workspace`, `tenant`, `jti`, `exp`, `nbf`, `iat`, `sub` and `iss`. This JWT is the workload authorization grant, a beta feature available by request.